`callCost` is the per-call variable in a TypeScript Claude Agent SDK pattern for totaling sequential, independent `query()` calls (no `resume` or `continue`). It starts at 0, is overwritten by each result whose `total_cost_usd` is above zero, and joins the overall total after the try/catch. Overwriting is correct because every result holds the call's running total, and the `> 0` test skips a zeroed result from a crash. The total is a client-side estimate.

```typescript
import { query } from "@anthropic-ai/claude-agent-sdk";

const prompts = [
  "Read the files in src/ and summarize the architecture",
  "List all exported functions in src/auth.ts"
];
let totalSpend = 0;

for (const prompt of prompts) {
  let callCost = 0;
  try {
    for await (const message of query({ prompt })) {
      if (message.type === "result" && message.total_cost_usd > 0) {
        callCost = message.total_cost_usd;
      }
    }
  } catch (error) {
    console.error(`Call failed: ${error}`);
  }
  totalSpend += callCost;
}
```